**Comparison: building on-premises AI infrastructure yourself or using Claude via AWS AI Factories**

An enterprise that wants the most capable AI models in its own data center needs AI infrastructure to run them. According to Anthropic, standing up that infrastructure takes specialized expertise and years of effort, and it adds ongoing operational complexity. Anthropic says that Claude via AWS AI Factories removes these barriers. The product, which Anthropic announced as available, lets enterprises run Claude in their own data center on a dedicated deployment that AWS builds and operates.

The work divides as follows under an AWS AI Factory.

| Responsibility | Who handles it |
|---|---|
| Data center space | Customer |
| Power | Customer |
| Cooling | Customer |
| Deploying the AI infrastructure | AWS |
| Operating the AI infrastructure | AWS |
| Security and operational standards | AWS, at the same standards as any AWS Region |
| Operator nationality | Customer and AWS, by joint agreement |
| Operator security clearance | Customer and AWS, by joint agreement |

The table has three kinds of entry. Physical resources come from the customer, and deployment and operation belong to AWS. The nationality and security clearance of the operators are the shared decisions, settled by both parties together and not by either one alone.

Once the AI Factory is live, it connects to the AWS services, tools, and data pipelines that the customer already uses.